A podcast network lists four jobs for Claude and has to assign a model to each on the Claude API.

* Refactoring the publishing backend goes to Claude Opus 5.6, the recommended default for most work, including complex agentic coding.
* A days-long investigative research agent goes to Claude Fable 5.2, the step up for the hardest long-running agentic and research tasks. It costs 2x Claude Opus 5.6 pricing.
* The producers' live editing assistant needs both speed and intelligence, which is the role of Claude Sonnet 5.6.
* Labeling back-catalog episodes is fast, cost-effective work for Claude Haiku 5.5.

One condition applies to the first two choices. Claude Opus 5.6 and Claude Fable 5.2 require 30-day data retention, although some organizations qualify to use them with zero data retention (ZDR). A configuration that doesn't meet the model-specific retention requirements gets a 400 error.